**Git lives in each person's profile, not in Program Files**

At Yuki's design agency, the packaging tool puts Git for Windows into each employee's own profile folder. She wants Claude Desktop to use that `ssh.exe` for SSH remote sessions.

Claude Desktop 4.4212.0 or later lets an administrator name an OpenSSH client under each user's `AppData\Local` folder, through an `sshClientPath` that starts with `%LOCALAPPDATA%\`. It is only for Windows devices with one user, not for devices that several users share. Versions before 4.4212.0 reject a per-user path, and every SSH connection on the device then fails, so Yuki installs the client and updates Claude Desktop before she delivers the path.

Program Files is the better location where packaging allows it, because the user, and any program that runs as the user, can replace a client under `AppData\Local`.